`--mcp-debug` is a Claude Code flag that was added in version 0.2.31 on April 2, 2025. Running Claude Code with it turned on MCP debug mode, which gave more information about errors from MCP (Model Context Protocol) servers. Custom slash commands arrived in that release as well.

```
claude --mcp-debug
```